A cloud engineer at an insurance broker set up Claude in Excel and Word so that requests pass through the company's own LLM gateway. Asked for last month's usage and cost, she starts reading about Anthropic's analytics tools and wonders which one to wire up.

Neither is the right place for her deployment. The Claude Enterprise Analytics API and the CSV exports from the admin console's usage analytics dashboard apply when users sign in to Claude for M365 (Claude for Excel, PowerPoint, Word, and Outlook) with their Claude accounts directly. When the add-ins connect through a third-party platform, such as Amazon Bedrock, Google Cloud Vertex AI, Microsoft Foundry, or an LLM gateway, usage and spend are tracked through the cloud provider's billing console and the gateway's logging instead.

To answer the request, she gathers figures from her gateway's logs and from her cloud provider's billing console.